The session tool runner (`client.Beta.Sessions.Events.NewToolRunner` in the Go SDK for Claude Managed Agents) executes allowed custom tool calls, but it sends no tool confirmations and does not show you the agent's messages. For that reason it runs beside an event loop that you write. Your loop retains its `ask` branch, which allows or denies calls that paused for a decision, while executing the tool is left to the runner.